**Q: If we turn off "Claude in Academy", does that lock our people out of the courses?**

No. "Claude in Academy" is an organization setting that covers only the Claude-powered features of Claude Academy, Anthropic's learning site at academy.claude.com. Two things depend on it: the option to ask Claude about the material being studied, and the lesson tools that take a passage and produce a diagram from it or quiz the learner on it. Switch the setting off and those features are hidden from your organization's members. The rest of Claude Academy keeps working for them, so signing in, working through courses, and earning completion badges are all unaffected.